Step 2 of the Task 4 (Chart Generation) workflow in the initiating-coverage skill, from `anthropics/financial-services`, extracts chart data into Python variables. Revenue by product and by geography comes from the Task 2 financial model, either read from Excel or defined manually. Gross, EBITDA and free cash flow (FCF) margin series are extracted too, along with discounted cash flow (DCF) sensitivity data from the Task 3 valuation. The numbers in the skill's code, such as these, are illustrative sample data:

```python
years = [2020, 2021, 2022, 2023, 2024, 2025, 2026, 2027, 2028, 2029]
product_a = [100, 120, 145, 175, 210, 252, 302, 363, 435, 522]
north_america = [150, 180, 220, 265, 320, 384, 461, 553, 664, 797]
```